**Case study: highlighting totals on scanned invoices with Claude**

A developer wants to draw a rectangle around the total on each invoice in a folder of PDFs, using bounding boxes from the Claude API. The model is on the standard image tier, which covers everything except Claude 4.7 and later and allows a 1568 px long edge and 1568 visual tokens.

The first design sent each PDF directly. It was dropped because PDF pages are rasterized (converted to pixels) on the server at sizes the developer has no control over, which leaves no reliable way to map a returned box onto the page. The application now rasterizes each page itself and holds an image of known size, 1075x1520.

Both of those sides are below 1568, so the developer expected the page to pass unchanged. The visual-token limit, which caps an image's processing cost, says otherwise: on the standard tier that scan is reduced to 924x1307. The application therefore resizes to 924x1307 before uploading. This is the most dependable arrangement, because the returned box can be drawn on the uploaded image without conversion. Marking the full-size scan takes one multiplication per axis, by 1075/924 for x and 1520/1307 for y.

The viewer component expects values from 0 to 1000, but the prompt does not ask for them. Claude models on both tiers do poorly with normalized coordinates, so the prompt reads:

```text
Return the bounding box of the invoice total as absolute pixel coordinates.
```

Normalization happens afterward in Python:

```python
x_norm = x * 1000 / 924
y_norm = y * 1000 / 1307
```